**The running `messages` list in a Claude agentic loop**

`messages` is the conversation history passed to `client.messages.create`. In an agentic loop on the Claude API, where tools are run and their results returned over multiple requests, create this list once and append to it. Do not rebuild the array for every call. Because the same list grows turn by turn, each request includes the complete prior context. In this Anthropic Python SDK excerpt for `claude-opus-5-6`, `client` is an `anthropic.Anthropic()` instance and `tools` holds the tool definitions.

```python
messages = [
    {
        "role": "user",
        "content": "Check what I have on Monday, March 30, 2026, then schedule a one-hour planning session that day that avoids any conflicts.",
    }
]

response = client.messages.create(
    model="claude-opus-5-6",
    max_tokens=1024,
    tools=tools,
    messages=messages,
)

# Later, on each pass of the loop, the same list grows:
messages.append({"role": "assistant", "content": response.content})
```